**In my last project an MCP server's address and its access token sat together in one config block. I assume a Claude Managed Agents agent written in Java works the same way?**

No. Managed Agents, which the Anthropic Java SDK exposes under `client.beta()`, splits the two. The agent definition declares which MCP server exists: `addMcpServer` on the `AgentCreateParams` builder receives a name and a URL, with no secret. The authentication for that URL is stored in a vault, a separate object that holds credentials, and a session attaches the vault when it is created.

```java
// On AgentCreateParams.builder(): name and URL only
.addMcpServer(BetaManagedAgentsUrlMcpServerParams.builder()
    .name("github")
    .url("https://api.githubcopilot.com/mcp/")
    .build())

// On SessionCreateParams.builder(): the credentials
.addVaultId(vault.id())
```

Your old config block therefore becomes two pieces, one on the agent and one in the vault.